Pro, Max, Ultra, Team, and Enterprise are the claude.ai plans from which a Claude Code routine can be triggered over HTTP. Being on one of those plans is not sufficient alone: Claude Code on the web has to be enabled, and the routine to be run (a saved prompt, repositories, and connectors) has to be set up first at claude.ai/code/routines. Together these are requirements for calling the experimental routine fire endpoint, `POST https://api.anthropic.com/v1/claude_code/routines/{routine_id}/fire`.